**The `{"type": "self"}` entry**

`{"type": "self"}` is a `predefined_agents` entry in Claude Managed Agents (beta) that lists the agent itself, so copies of it can do the work.

```json
"predefined_agents": [{ "type": "self" }]
```

If the session was created with agent configuration overrides, they apply to the agent that the session runs and to these copies. Entries that reference an agent by ID are unaffected. The list belongs to the `multiagent_20261001` type of the `multiagent` block, which is not available on Amazon Bedrock.